**How an approved increase request looks in the Claude API example**

The values `"approved"`, `"daily"` and `{"type": "decision"}` appear together in the sample response for a retrieved spend limit increase request. In the Claude API's Get Spend Limit Increase Request example, `"approved"` belongs to `status`, `"daily"` belongs to `period`, and the small object `{"type": "decision"}` belongs to `resolution`. Two timestamp strings in the form `"2019-12-27T18:11:19.117Z"` accompany them, and they sit in the fields `created_at` and `resolved_at`.